No API keys need to be configured when connecting Claude to Lovable's AI-powered app builder through the claude.com plugin marketplace. The reason lies in the server that carries the connection: it is a remote MCP (Model Context Protocol) server, and it handles authorization with OAuth 2.1. This is Lovable's official MCP server, and it comes bundled inside the plugin called Lovable.